**Does `headers` on a Claude API telemetry destination update replace the whole set or merge?**

It merges. For `POST /v1/organizations/telemetry_destinations/{destination_id}`, the API combines your `headers` map with the destination's registered headers (those sent with each OpenTelemetry delivery) by name, ignoring case. A string sets or replaces that header, `null` removes it, and headers you don't mention stay as they are.

Any request that sets a header value must include `endpoint_url` too, and the current URL is accepted:

```json
{
  "endpoint_url": "https://collector.example.com",
  "headers": { "x-collector-key": "NEW_VALUE", "x-old-header": null }
}
```

If `endpoint_url` moves to another hostname or port, all registered headers are removed first.